A cybersecurity seller knows her prospect's background well but freezes when it comes to the first thing to say in the room.

Conversation Starters, section 7 of the Sales/BD (business development) template in the S&P Global plugin's tear-sheet skill, offers 2-3 suggested talking points synthesized from the rest of the briefing and framed as questions. Each one must reference a specific strategic priority from Section 3, Strategic Priorities & Management Commentary, because the template considers generic questions useless. One example pattern reads: "With your [margin expansion target from Section 3], are you evaluating tools that could accelerate that timeline?"

She may not find these questions on every briefing. The template lists sections in priority order and cuts from the bottom when space is constrained, so Conversation Starters is the first to be cut.